A product specialist at a payroll software firm gets tagged several times a week with the same question from salespeople. Her manager suggests writing everything down once in a searchable library, and she doubts it would stay accurate.

Asana faced this pattern before it used AI teammates, its name for AI agents. As features launched, sellers and customer success staff posted the same questions repeatedly in a shared Slack channel and @-mentioned subject-matter experts each time. In Anthropic's September 29, 2026 article on Asana, Chief Product Officer Arnab Bose said a searchable knowledge base wasn't a practical solution because the answers are nuanced and they change. "You kind of need to have some amount of taste-making around what is the current state of the product," he said.

Asana instead turns each Slack question into a task that an agent picks up.